One file can be enough to package expertise for Claude on Claude Platform, as `skills/nda-review/` shows with its lone `SKILL.md`. When more material is needed, the folder grows. Markdown references can sit next to the main instructions (`datasources.md` and `rules.md` in `skills/bigquery/`), code can join them (`extract_fields.py` beside `forms.md` and `reference.md` in `skills/pdf/`), and files can be nested (`spec.md` and `editing.md` in `skills/docx/ooxml/`, or utilities in a `scripts/` folder). Every one of these layouts is an Agent Skill directory.